Leftover unencrypted secrets are unusable by a self-hosted Claude Managed Agents server that has an encryption key, so they must be encrypted. With Docker Compose, two commands in the new release's Compose directory do the job. One builds and starts the `cma-server` service, and the other selects the binary for the container's architecture and runs it against `/etc/cma-server/config.yaml`:

```bash
docker compose up --build -d cma-server
docker compose exec cma-server sh -ec '
  case "$(uname -m)" in x86_64) plat=linux_amd64 ;; aarch64) plat=linux_arm64 ;; esac
  exec "/opt/cma-server/bin/$plat/cma-server" reseal -config /etc/cma-server/config.yaml'
```

The subcommand that performs the encryption is `reseal`.